Returning from a meeting, a backend developer named Lucas finds a turn in his terminal that he never asked for. Before leaving he had used `/goal` to give Claude Code a completion condition, and a subagent was still working in the background.

What he sees is an idle check-in. A check-in comes due once background work has kept a goal waiting for 30 minutes by default, and it asks Claude to review the running tasks. In an interactive session, Claude Code doesn't wait for the next prompt to deliver it: it starts a turn on its own while the session is idle. Should the background work have stopped without reporting a result, Claude Code asks Claude to continue toward the goal.

Idle check-ins require Claude Code v2.1.236 or later, happen only in interactive sessions, and are limited from v2.1.246 to three per goal between prompts.